`files-api-2025-04-14` and `skills-2025-10-02` are the old beta headers for the Files API and the Skills API on Claude Platform. Both APIs are now out of beta and need no header. Requests that still send one of these values keep working, but the responses come back in the old beta shapes.